Choosing a grading model from another provider, or assembling several judges from different model families and taking their majority vote, reduces a bias that matters when an eval's judge shares a family with one of the models being tested. Judge models tend to favour answers that look like their own writing. In `audit.md`, the checklist of Anthropic's eval-audit-and-sweep skill for the "Picking the Right Model" workshop, this bias is listed under the name self-preference.